**Does Claude Haiku 4.5 use the same computer use header as Claude Sonnet 4.6?**

*I have computer use running on Claude Sonnet 4.6 with `computer-use-2025-11-24`. I'd like to try Haiku 4.5 too. I can reuse that header, correct?*

No, Claude Haiku 4.5 needs a different one. The computer use tool, which gives Claude screenshot, mouse, and keyboard control of a desktop, requires the beta header `computer-use-2025-01-24` on Claude Haiku 4.5. The values look alike, so check the month: it is `01` for Haiku 4.5 and `11` for Sonnet 4.6.

The tool version changes as well. Claude Haiku 4.5 uses `computer_20250124`, which is in beta, and that version needs its header on every request. With the Python or TypeScript SDK, pass the header through `betas` in the beta namespace.